# UX specification: states of the agent status line

**Scope.** A web app runs Claude Sonnet 5.6 on the Messages API with `thinking.display` set to `"updates"` and the beta `thinking-display-updates-2026-08-18`. It streams responses and shows progress updates, which are brief notes that Claude writes between tool calls about its findings and next step.

**State 1: new update.** A thinking block has text. Replace the status line with that text.

**State 2: empty thinking block.** Render nothing. With this display value, reasoning blocks arrive empty. That includes interleaved thinking, the reasoning that Claude does between tool calls. Progress updates are not reasoning, and a response can carry either kind or both.

**State 3: short silence in the stream.** Keep the previous status visible. A gap of several seconds ahead of a progress update is normal timing, so the interface must not label it as an error.

**State 4: several steps with no update.** Keep showing activity from the tool calls themselves. Claude Sonnet 5.6 writes fewer updates under two conditions: when the effort setting is higher, and when the chain of tool calls is long. Designs should be reviewed against runs of both kinds, since a layout that expects one note per step will look empty there.

**State 5: remark sent as text.** Claude can skip an update or put a short remark in a text block instead. Display the text block normally.

**State 6: cut-off notice.** A response that is interrupted before finishing can close with a progress update stating that it was cut off. That note may be the last one the user sees for the response, so it should not be styled as a success message.